**Q: All I have is some Excel exports and no warehouse linked to Claude. I assume Anthropic's Data Analyst plugin is useless for me until that's set up?**

That assumption is mistaken. The Data Analyst plugin in anthropics/knowledge-work-plugins can be used without a data warehouse connection, in two ways. You can paste SQL results or upload CSV/Excel files, and Claude analyzes and visualizes them. Your Excel exports fit this route.

Alternatively, Claude can write SQL queries for you to run manually, and you then give it the results to analyze. The plugin's README does recommend connecting a data warehouse MCP server for the best experience, because Claude can then query the warehouse directly, but the connection is not required.